An auditor at a hospital network needs to read what happened in members' Claude Code and Cowork sessions last week, and asking people for screenshots isn't working. The network's Claude Enterprise organization has the HIPAA configuration applied, which brings sessions on members' own computers, called Claude Code (local mode) and Cowork (local mode), under its Business Associate Agreement (BAA) with Anthropic.

The Compliance API is the right tool. Those local sessions are available through it when the Compliance API is turned on for the organization, and the BAA covers this use. Two limits shape the audit. Sessions are readable for up to 30 days, so last week is within reach but last quarter is not. Claude Code sessions also aren't captured while the organization has zero data retention (ZDR) for Claude Code, so the auditor should confirm that status if they are missing.